A solutions consultant has a notebook that runs cleanly from top to bottom, yet a reviewer says readers would not know whether the technique suits their own project. The content quality items in the cookbook-audit skill's checklist, in the anthropics/claude-cookbooks repository, name what is missing.

A cookbook should explain why its approaches work and discuss when to use them. It should mention limitations and considerations, provide transferable knowledge, and show appropriate model selection. The skill gives its reasoning in its description of a good cookbook: besides solving today's problem, it helps users understand the principles behind the solutions and recognize when and how to adapt them. By transferable knowledge it means patterns and principles that apply beyond the specific example.